**Sharing a customized /recruiting-pipeline skill**

A customized `/recruiting-pipeline` skill in Claude Cowork carries your intake questions, your leveling guide, and your spec template. The skill comes from the Human Resources plugin and runs the hiring-manager intake. Sharing your version with teammates means every hiring manager runs the same intake, and recruiting receives a complete role spec before the first call instead of after it.